Three friends produce a film podcast, and each works on a different kind of computer. Jonah edits on a Windows PC, Leila writes on a Mac, and Sven runs Linux. They want one shared way to look up Reddit discussions from Claude Desktop, and they do not want to pick something that leaves one of them out.

Reddit MCP Buddy, a plugin in the Claude marketplace on claude.com for browsing Reddit in Claude Desktop, is described in its listing as cross-platform. The listing states that it "Works on Windows, macOS, and Linux." Those are the three operating systems the podcast team uses, so the plugin's stated support covers Jonah, Leila and Sven alike.

The plugin's marketplace page has an "Add to Claude" button for adding it.